**Built-in browser still off on bootstrap-configured devices**

An admin of Claude Desktop on third-party (3P) may enable the built-in browser on a device, restart the app, and still find no **Browser** pane in tasks or Code sessions. One cause is a bootstrap server. When devices use one, a local-only value isn't enough to switch the browser on, and the setting has to come from the server's response. The fix is to put `builtinBrowserEnabled` with the value `true` into the configuration that the bootstrap server returns.